Updating `tools` on an idle Claude Managed Agents session has two different effects on web domain filters in a multiagent setup. The coordinator's `allowed_domains` and `blocked_domains` change, and every thread is subject to the new lists from its next turn. A roster agent's own lists are untouched and remain as they were defined at session create. Since a roster agent is bound by both sets, the update still alters what it can reach.